`/design-system` is a command in the Design plugin for Claude Cowork. It does three jobs on a design system: it audits, documents or extends it. For audits, the command ships already structured to examine components for naming, token use and hardcoded values, which makes it a starting point for a design system drift review of shipped screens and pull requests. It requires the Design plugin, which may not be available yet if an admin manages plugins.